Limiting a pilot to a few volunteers inside your main Claude Enterprise organization won't work when the pilot involves your own AWS KMS key. The key covers the entire organization, only one is accepted, and all users see some features change or turn off after it's added. There's also no way back, because the key stays permanently and can't be exchanged. For that reason, an experiment with customer-managed encryption keys (CMEK) should run in a different organization.